# Decision guide: which Claude Code telemetry attribute or setting answers the question

These choices concern two OpenTelemetry events from Claude Code: `claude_code.user_prompt`, logged when a prompt is submitted, and `claude_code.assistant_response`, which records Claude's replies.

**To read prompt content, should a query use `prompt` or `prompt_text`?** The values are identical, and both stay redacted until `OTEL_LOG_USER_PROMPTS=1` is set. Choose `prompt_text` when the backend turns dotted attribute names into nested objects. There `prompt.id` becomes `id` within an object called `prompt`, and the prompt string can be lost. The attribute requires Claude Code v2.1.287 or later.

**To export prompts with or without replies, what should be set?**

| Goal | Settings |
| - | - |
| Prompts and replies | `OTEL_LOG_USER_PROMPTS=1`, with `OTEL_LOG_ASSISTANT_RESPONSES` unset or `1` |
| Prompts only | `OTEL_LOG_USER_PROMPTS=1` and `OTEL_LOG_ASSISTANT_RESPONSES=0` |

The explicit `0` matters because an unset `OTEL_LOG_ASSISTANT_RESPONSES` hands control of response text to `OTEL_LOG_USER_PROMPTS`.

**To learn where a command came from**, read `command_source` on the prompt event. Its values are `builtin`, `custom`, and `mcp`. It cannot separate plugin commands from other custom commands, since plugin-provided ones report as `custom`.

**To learn which part of Claude Code requested a reply**, read `query_source` on the response event. It names the issuing subsystem, for instance `"repl_main_thread"`, `"compact"`, or `"agent:custom"` when a user-defined subagent made the request.

**To split replies by model**, use `model` on the same event, which holds an identifier such as "claude-sonnet-5".